**Q: With the Deel plugin for Claude, I can just type ordinary requests instead of learning a query syntax, right? And what kinds of jobs does it cover?**

Yes. Deel's listing in the Claude marketplace says the plugin's tasks are all done in natural language. It names five kinds of work: managing contracts, tracking payments, handling time-off, running payroll calculations, and querying HRIS data. HRIS stands for human resources information system, meaning your people records. These tasks run against the Deel account that you connect to Claude, and the listing describes them as taking action across your entire global workforce.